**Four questions developers ask before their first async tool call**

The Claude Messages API lets an application answer a slow custom tool call at once with a *running result*, which is a `tool_result` block whose `status` is `"running"`, and send the outcome afterward as a *late result* for the same call. The request also declares the wait tool, `{ "type": "wait_20261101", "name": "wait" }`. This feature is called async tools, and it needs no beta header of its own.

*Can I keep using the SDK's tool runner?*
No. The tool runner has no support for async tools. When Claude calls `wait`, the runner treats it as an unknown tool and replies with an error such as `Error: Tool 'wait' not found`. A tool function also has no way to return a running result. Write the loop yourself and call the Messages API directly.

*Why doesn't my SDK recognize `status` or the wait tool?*
The installed version may be too old. The latest version of the Anthropic SDK has types for both the `status` field and the wait tool. A coding assistant that finds the types missing should ask the user before upgrading.

*Does any Claude model work?*
Only Claude Opus 4.8 and newer models support async tools. An older model returns a 400 error for a request that has the wait tool, a running result or a late result.

*My model is supported, so why do I still get a 400 error?*
One possible cause is the organization's settings. Async tools aren't available to an organization with HIPAA readiness enabled, and the same three things trigger a 400 error there: the wait tool, a running result or a late result.